**Internet reachability requirement for Claude Tag connections**

Claude Tag's internet reachability requirement applies to every connected service that Claude reaches from an Anthropic-hosted environment. Such a service must accept traffic from the internet, though its owners may restrict that traffic with an IP allowlist. If the service is reachable only inside the organization's private network, it can't be connected from that environment. Private networking options such as PrivateLink or VPC peering are not supported.